**`use_pty` on the self-hosted Agent Proxy VM**

`use_pty` is a sudo setting to verify on the Linux VM of the self-hosted Agent Proxy (public beta), the proxy for Claude Code self-hosted runners, before running any `sudo -u agent-proxy` command. List the current sudo settings and look for it:

```bash
sudo -l
```

If `use_pty` is absent from the output, open the sudo configuration with `visudo` and add this line:

```
Defaults use_pty
```